On his MacBook, a film producer has just added Claude to Outlook and cannot see it anywhere in the window. He keeps the preview of messages hidden to fit more of the inbox on a small screen.

Claude for Outlook on Mac depends on the Reading Pane, the area that previews a selected message. He opens the View menu and sets the Reading Pane to Right or Below, because Microsoft states that add-ins are unavailable otherwise. Next he selects a message and then selects Claude on the toolbar. If the button is not shown, he selects the ellipsis button on the toolbar and picks Claude there.

On a Mac, the add-in also requires a Microsoft 365 subscription and macOS 13.3 or later. Since it may not appear right away in desktop Outlook, a restart of Outlook is worth trying.